**Explicit `fallbacks` list or `fallbacks: "default"`: any difference for async tools?**

They treat unsupported models differently. The rules apply to any Claude Messages API request that contains the wait tool, a running result (a call is still in progress), or a late result (delivered afterward for an earlier call).

With an explicit list, server-side fallback is strict: every model named in `fallbacks` must support async tools, and a single model without that support makes the request return a 400 error.

With `fallbacks: "default"`, the API skips the fallback models that lack async tool support. Skipping can leave no fallback model for the refusal's category, and in that case the refusal stands, so your application still needs to handle refusals.